An IT lead at a logistics group keeps a hand-edited spreadsheet of who changed what in the company's Claude setup, and it is always a week behind. She wants a script to pull that history instead.

The Claude API's Compliance API has an endpoint for this, called "Query compliance activities":

```
GET /v1/compliance/activities
```

It lists compliance activities for the authenticated tenant. The tenant is the caller's parent organization. If the caller's organization has no parent, the tenant is that organization itself. The response is a paginated list, so her script fetches it page by page until `has_more` is `false`. The list can be filtered by various criteria, for example by activity type with the `activity_types[]` query parameter.